Cox Communications' agentic go-to-market pilot was running, as of June 29, 2026, on small business buyers who purchase a single product digitally, a slice that is challenging to serve with dedicated human attention. The target was on the order of 1,000 new customers in four to six weeks. In Anthropic's case study, Head of AI Eric Pace called the pilot "a blueprint we can apply everywhere," driving toward Cox's goal of making the company 10x what it is.